**`commitfiles/`, `deploys/` and `files/` under a Sentry release**

Three sub-paths of `/api/0/organizations/{org}/releases/{version}/` cover a release's details. `commitfiles/` answers GET with the changed files. `deploys/` supports GET and POST, and its POST body has `environment`, `name`, `url`, `dateStarted` and `dateFinished`. `files/` holds source maps and debug files, supports GET and POST, and expects its POST as `multipart/form-data`. The sentry-api skill in Anthropic's claude-tag-plugins repository documents all three.

```
GET      /api/0/organizations/{org}/releases/{version}/commitfiles/
GET/POST /api/0/organizations/{org}/releases/{version}/deploys/
GET/POST /api/0/organizations/{org}/releases/{version}/files/
```